**Long agent sessions on Claude Fable 5.1 start with tricky planning and end with dull cleanup. Must I stick to one effort level to keep my cache hits?**

You don't have to. Claude Fable 5.1 lets you change effort, the setting for how many tokens Claude spends, in the middle of a conversation. The mechanism is a per-message `output_config`, and a change made this way preserves the prompt cache.

In your sessions, that could mean planning at `high` (the Claude Fable 5.1 default) and switching to `medium` or `low` for cleanup, once your evals show that quality holds at the lower level.

Claude Opus 5.5 offers the same feature. A per-message `output_config` changes its effort level mid-conversation, and the prompt cache is kept there too.